An appliance-repair helpdesk sends Claude Sonnet 4.6 the same long service manual with every question and relies on the prompt cache to reuse it. Its developer logged one miss on Monday, when he let Claude decide its own thinking, and another on Thursday, when he put the fixed token allowance back. The manual's text never changed.

Both misses are expected on the Claude API. Thinking settings are part of the cached prompt, so altering them in either direction makes the next request miss. Monday's move to adaptive thinking, in Python SDK arguments:

```python
thinking={"type": "adaptive"},
output_config={"effort": "high"},
```

Thursday's return to extended thinking:

```python
thinking={"type": "enabled", "budget_tokens": 10000},
```

Claude Opus 4.6 behaves the same way when `budget_tokens` is restored. On either model, make the rollback between turns, and remember that extended thinking is deprecated there.